**Future enhancements for listeners in the email-agent demo**

The future-enhancements list for listeners, the event-driven TypeScript scripts of the Claude Agent SDK email-agent demo, names ten ideas that are proposed only:

- categories or grouping
- execution history and logs
- conditional chaining, where one listener triggers another
- rate limiting for high-frequency events
- a testing or simulation mode
- analytics such as trigger counts and execution times
- a user-level management UI
- templates or a marketplace
- multi-condition filters with AND/OR logic
- custom event types